# Code review: a half-migrated per-user cost script

A Claude Enterprise team is moving a Python script from the legacy `user_cost_report` to the cost endpoint of the Usage and Cost Analytics API (beta). The submitted loop still assumes the old row layout:

```python
rows = client.beta.organization.analytics.cost.list(
    starting_at="2026-09-01T00:00:00Z",
    ending_at="2026-10-01T00:00:00Z",
    group_by=["actor", "product"],
    limit=100,
)

for row in rows:
    print(f"{row.actor.user_id}: {row.amount}")
```

**Field paths.** `row.actor.user_id` and `row.amount` belong to `user_cost_report.list`. On `cost.list`, the actor (the identity behind the requests) is at `row.group.actor` and the money is at `row.cost.amount`.

**Missing filter.** The legacy report held one row per user. Grouping by actor with no `actor_types` filter also yields non-user identities and a row with `actor: null` for usage that isn't attributed. Restrict to `user_actor` and guard the read:

```python
client = anthropic.Anthropic()

rows = client.beta.organization.analytics.cost.list(
    starting_at="2026-09-01T00:00:00Z",
    ending_at="2026-10-01T00:00:00Z",
    actor_types=["user_actor"],
    group_by=["actor", "product"],
    limit=100,
)

for row in rows:
    actor = row.group.actor
    if actor is not None and actor.type == "user_actor":
        print(f"{actor.user_id} {row.group.product}: {row.cost.amount}")
```

**Product labels.** Anything consuming `row.group.product` will see Claude Tag as `claude_tag`, where the legacy reports said `claude-tag`. As a `products[]` filter value, both forms are accepted.

**Narrowing to named people.** The filter once called `user_ids[]` is `actor_ids[]` here, and it expects the same tagged `user_...` IDs.

**What needs no change.** The key carries over, and the sole new header, `anthropic-beta: analytics-usage-cost-2026-08-24`, is sent by the SDK. The earliest date, 456-day lookback, 31-day span, cursor rules, `data_refreshed_at` and organization-level rate limit stay as they were, as do the user `actor` fields, the metric and amount fields, and the remaining filter and dimension names and values.